# Troubleshooting: 400 and 404 responses from an MCP Streamable HTTP server

These entries apply to Model Context Protocol (MCP) servers that implement the Streamable HTTP transport at revision 2026-07-28. Read the JSON-RPC error in the response body, because the HTTP status alone does not identify the cause.

**`400 Bad Request` with `HeaderMismatch`.** One cause is that the `MCP-Protocol-Version` header names a different version from the `io.modelcontextprotocol/protocolVersion` field in the body's `_meta`. The server must refuse such a request. Send the same value in both places.

**`400 Bad Request` with `UnsupportedProtocolVersionError`.** The server does not implement the version you asked for. It may never have heard of that version, or it may know it and have chosen not to support it; the required response is the same either way. The error lists the versions the server does support.

**`404 Not Found` with JSON-RPC code `-32601` (`Method not found`).** You reached a modern MCP endpoint, but it does not implement the RPC method you called. The JSON-RPC error body is what separates this from a `404` sent by a legacy HTTP+SSE server (the transport from protocol version 2024-11-05) that does not host the modern MCP endpoint.

**An old client works with one server and is rejected by another.** Protocol versions earlier than `2025-06-18` did not define `MCP-Protocol-Version`, so clients built on them omit it. A server that supports those clients may interpret a header-less request as version `2025-03-26`. That fallback is optional. A server with no support for such clients must reject any request that lacks the header.